An observability engineer at a publishing house sees each Claude call as one long bar in his traces. He can't tell whether the wait came from the model or a web search, and one team calls the API without any SDK.

Claude SDK spans stop at the network boundary. Model runs, server tools, context compactions and Managed Agents turns happen inside the Claude API, which exports them as its own OpenTelemetry spans to a telemetry destination. A destination is an OTLP/HTTP endpoint plus headers, registered for the organization in the Console.

It needs no code changes and covers every client in the organization, SDK or not, so the other team's calls appear too. An organization can have up to 10 destinations, each scoped to all or some workspaces. Only organization admins can add one. API spans are in beta and are unavailable on Amazon Bedrock, Google Vertex AI and Microsoft Foundry.